Logs play two roles in securing an MCP tunnel on Claude Platform (research preview). Day to day, they feed alerts, which should fire on warnings, errors and unusual traffic patterns from the tunnel stack. Following a suspected breach, they become material for inspection: the proxy, cloudflared and MCP server logs for the window of suspected compromise should be reviewed before the new tunnel is brought online. Claude Enterprise defines its own breach-response steps.